**Q: I'm raising Claude Desktop retention to `3650` before our move to Claude Enterprise, but our config has `coworkSessionRetentionDays` and no `taskSessionRetentionDays`. Is that a different setting?**

It's the same setting: `coworkSessionRetentionDays` is the earlier name of `taskSessionRetentionDays`. Put `3650` under whichever name your configuration already has. If both names appear, set both values.

A Claude apps gateway has its own rule. There, use the name `coworkSessionRetentionDays`, and set the retention keys (that one, `chatSessionRetentionDays`, and `codeSessionRetentionDays`) in the catch-all policy and in every other policy that sets any of them. Make these changes before updating Claude Desktop, because chats and sessions deleted for being idle can't migrate from your cloud provider to Claude Enterprise.